People collaborate with AI in more than one way, and Claude Academy sorts the key ways into a set of three. Their names are Automation, Augmentation, and Agency. The set comes from the course "AI Fluency: Framework & Foundations", where it appears beside a different list, the four core competencies known as the 4Ds (Delegation, Description, Discernment, Diligence).